**`BatchCreateRequest` and `batches.create` (Claude API Rust SDK)**

`BatchCreateRequest` is one entry in a Claude message batch. In the Rust SDK its builder joins a `custom_id`, an identifier that the caller picks, to `params`, a `BatchCreateRequestParams` value. A collection of these entries goes to `batches.create(requests).await?`, which submits them to the Message Batches API and returns the batch.

```rust
let request = BatchCreateRequest::builder().custom_id(id).params(params).build();
let requests = [request];

let batches = client.messages().batches();
let mut batch = batches.create(requests).await?;
```